**`web_search`: what the domain list covers**

`web_search` in Claude Managed Agents (beta) returns results only from the sites named in its `allowed_domains` list. Results include text from pages, so the list also determines which sites' text reaches the agent. List the sites you want results from and trust to be accurate. The list filters results only: the search query still reaches the search provider.